Three entries appear in the link step when building the example Zoom Video SDK bot for Linux:

```cmake
target_link_libraries(${PROJECT_NAME}
    videosdk
    ${GLIB_LIBRARIES}
    pthread
)
```

GLib is found beforehand with `find_package(PkgConfig REQUIRED)` and `pkg_check_modules(GLIB REQUIRED glib-2.0)`. The minimum CMake version is 3.14, and C++17 is marked as required. These settings sit in the `CMakeLists.txt` of the project `ZoomVideoSDKBot`, from the Session Join Pattern example in the partner-built Zoom plugin of anthropics/knowledge-work-plugins.